**Where does the "Working with ...?" wording in the plugin tip come from?**

Our Claude Code plugin's name reads awkwardly in the spinner tip. Can I change the phrase?

Set `topic` in the plugin's `relevance` object in `marketplace.json`. It's an optional string of at most 64 characters that fills in "Working with *topic*?" in the spinner tip. When you leave it out, Claude Code uses the plugin name with each hyphen segment capitalized. A product name such as `Terraform` is a common choice, and a domain such as `design` works when the plugin name doesn't sound natural as a topic.

```json
"relevance": {
  "topic": "Terraform",
  "signals": { "cli": ["terraform"] }
}
```